Wholesale orders reach a bakery as messy emails, and a small service asks Claude to turn them into line items. After the team swapped in a key that works across several workspaces, every call came back rejected with a 400.

That new credential is a Developer API key scoped to the organization. Because it can work in more than one workspace, each Claude API request made with it must say which one to use, through the `anthropic-workspace-id` header. Leaving it out produces an `invalid_request_error` with this message:

`This API key is not scoped to a workspace, so this request must include the anthropic-workspace-id header with the ID of the workspace to use. Add the header, or use an API key that is scoped to a workspace.`

Either fix works. One exception matters: Admin API requests refuse the header, so any Admin API calls from the bakery's tooling must omit it.